**Briefing: regulatory content in an aia-generation assessment**

*Scope.* This briefing covers Section 6, "Regulatory classification", and the closing citation warning in the default AI impact assessment (AIA) template of the aia-generation skill, part of the ai-governance-legal plugin in anthropics/claude-for-legal.

*Organization.* The template gives one subsection to each regime in the regulatory footprint (the list of regimes in the plugin's practice profile) that applies to the system. A subsection states the tier with a pinpoint citation to the controlling provision, any prohibited practices triggered, the applicable obligations with citations, the effective or enforcement dates, and anything ambiguous or still open to interpretation.

*Separate deliverable.* Each subsection also asks whether a fundamental-rights impact assessment (FRIA) is required, for example under EU AI Act Art. 27 or an equivalent in another regime. A yes means a distinct document, since the AIA does not subsume it.

*Companies with two roles.* Where the profile's `AI role` is `Both`, meaning provider and deployer, this table is mandatory:

```markdown
| Obligation | As provider | As deployer |
|---|---|---|
| [specific obligation + pinpoint cite] | [what applies / does not apply] | [what applies / does not apply] |
```

*Reliability.* The "Cite check" notice warns that the regulatory citations were generated by an AI model and have not been verified against primary sources. Before anyone certifies or relies on the assessment, every cited provision needs checking in a legal research tool such as Westlaw, EUR-Lex or the firm's platform, confirming the pinpoint, currency and any delegated or implementing acts. Tags such as `[EUR-Lex]` and `[web search — verify]` show origin. Citations tagged `verify` carry higher fabrication risk and come first.